Swapping tools is unnecessary when a Claude API agent moves between opt-in use of parallel subagents and default use of them. Anthropic's Python orchestration mode example writes both rules into a single tool description. While the mode is active, the model has standing consent to write and launch a workflow for each substantive task with no prior question to the user. After the `MODE_EXIT` system message, that consent lapses and the ordinary per-request opt-in rule governs. The tool in both cases is Workflow.